Two charts sit on a tax-season wallboard at a bookkeeping startup: one for how much Claude the product consumes, one for what it spends. The first chart fills in and the second is denied. The wallboard's role was granted only `ListAccountUsage`.

On Claude Platform on AWS, the Usage and Cost Analytics API has a separate IAM action for each read:

```text
GET /v1/organizations/analytics/usage   ListAccountUsage
GET /v1/organizations/analytics/cost    ListAccountCost
```

Granting `ListAccountCost` as well authorizes the spending chart.

To trace these calls in AWS CloudTrail, the developer should look among Data events. The path can mislead: workspace routes such as `GET /v1/organizations/workspaces` also live under `/v1/organizations` and are logged as Management events, but the usage and cost routes are both logged as Data events.